**The protocol version appears twice on MCP's Streamable HTTP transport**

When a Model Context Protocol (MCP) request under version `2026-07-28` travels over Streamable HTTP, its protocol version shows up in two places with an identical value. The first is the `_meta` field, where all requests declare it:

```json
"_meta": { "io.modelcontextprotocol/protocolVersion": "2026-07-28" }
```

The second is specific to Streamable HTTP, a header named `MCP-Protocol-Version`:

```http
MCP-Protocol-Version: 2026-07-28
```